**Decision model**

A decision model, as the Claude Academy course AI Fluency for Scientists (beta) defines it, is a table describing a choice. It lists the criteria for the choice, how much each criterion counts, and a score for every option. The amount that a criterion counts is called its weight. Learners ask Claude to build such a table for a decision that they currently face.